**People keep getting "Failed to call tool" when Claude touches Microsoft 365. Cause?**

A permission that Claude's Microsoft 365 connector uses may have been selectively revoked in Microsoft Entra. There are two ways to respond. Members can turn off the corresponding tool in their Microsoft 365 settings, which suppresses the error. Or an admin can restore the permission by repeating the manual admin consent steps in Microsoft Entra ID.

Repeating admin consent grants the connector's full current permission set, write permissions included. If you had revoked any write permissions on purpose, revoke them again afterward.